Kofi, a backend developer at a logistics startup, has been told to connect the company's routing service to Claude. He has three blog posts open that contradict each other, and he wants to know which reference to trust and where to get working libraries.

For building servers with the Model Context Protocol (MCP), Anthropic's open standard for connecting AI applications with tools and data sources, the source of truth is the MCP documentation at modelcontextprotocol.io/docs. The starting resources are:

* The open specification at modelcontextprotocol.io
* The TypeScript SDK at github.com/modelcontextprotocol/typescript-sdk
* The Python SDK at github.com/modelcontextprotocol/python-sdk
* Cloudflare hosting support with OAuth

Kofi's team writes Python, so he starts from the Python SDK and settles the blog posts' disagreements against the MCP documentation. People who add his finished server to Claude will see it as a connector.